Does a personal-styling app need a second beta header? Its Claude API requests already send `server-side-fallback-2026-07-01`, and the developer is adding a custom retry that picks the next model by business rules while keeping the re-caching bill down.

The feature involved is fallback credit, a Messages API beta in which a refusal returns a `fallback_credit_token` that lowers the cost of a retry on another model. On the Claude API, `server-side-fallback-2026-07-01` or `server-side-fallback-2026-06-01` already meets its header requirement, so nothing has to be added. Claude Platform on AWS, Claude Models on Google Cloud (Anthropic managed) and Microsoft Foundry accept them as well. They are not listed for Amazon Bedrock, Amazon Bedrock (bedrock-runtime) or Claude Models on Google Cloud (Google managed).

One conflict matters for this app: a retry that redeems the token can't set `fallbacks`.